A screenwriting tool lets authors brainstorm plots with an agent. As the team grows, the lead developer wants to know where past conversations are kept and what governs access to them.

In Claude Managed Agents (beta), session history lives on Anthropic's servers, outside the sandbox, and stays there until you delete the session. Three things limit it: the API keys for the workspace, the Developer and Admin roles in the Claude Console, and session deletion.

The lead therefore has three jobs. First, control who holds the workspace's API keys. Second, review which teammates have the Developer or Admin role in the Claude Console. Third, delete sessions whose brainstorming is no longer wanted, since transcripts persist until that happens.